# Requesting high output-tokens-per-second inference in a Claude batch

High output-tokens-per-second inference, known as fast mode, can be requested for an individual request in the Claude Message Batches API. On some models the mode needs the beta header `fast-mode-2026-02-01` as well. The value that enables it is `"fast"`, the other named value is `"standard"`, and both belong to the optional `speed` parameter inside the request's `params`.